**With offset pagination I've been burned by rows shifting mid-export. If new usage lands while I page through the Claude Code Analytics API, will I skip or repeat records?**

You won't. The Claude Code Analytics API paginates with a cursor rather than an offset. The cursor, returned in `next_page` and sent back as the `page` parameter, encodes where the last record sat, so paging stays stable when new data comes in.

A pagination session, the series of requests in which you follow those cursors, also holds a consistent data boundary. That boundary is what keeps records from being dropped or returned twice.

You may still see the same user or API key in several records for one day. Those are distinct records for different combinations of fields such as `terminal_type` and `is_remote`, and they should be added together.